**HIPAA-ready organizations and migrated project memory**

A HIPAA-ready organization that migrates Claude Desktop from a cloud provider to Claude Enterprise gets different handling of project memory. In other organizations with memory migration and **Chat and Cowork unified** on, a migrated project's memory can go to the user's Claude account, depending on the user's memory setting. In a HIPAA-ready organization, that memory isn't sent to the account at all, and the memory setting being on or off has no effect.